The new operations lead at a small furniture workshop has found project plans in one app, to-do lists in another and assembly instructions in scattered documents. While browsing the Claude marketplace on claude.com, he comes across a product he has never used and wants to know what kind of tool it is.

The product is MeisterTask. According to its Claude marketplace listing, MeisterTask is a work management platform, hosted in Germany and built on simplicity. The listing says that it "brings together all your projects, tasks, and documentation in one place." That description matches his problem of three kinds of material kept in three locations. The same listing presents an integration with Claude that can create, search, and update MeisterTask tasks, projects, and notes, so the platform and the assistant can be used together.